**Q: I'm new to this. When the Claude Code Action weekly maintenance example runs, what chores is Claude asked to do?**

Its example prompt, in the solutions guide of `anthropics/claude-code-action`, lists five tasks. Claude is asked to check package.json for outdated dependencies, scan for security vulnerabilities with `npm audit`, review open issues older than 90 days, check recent commits for TODO comments, and verify that the examples in README.md still work. The wording in the prompt is:

```yaml
prompt: |
  REPO: ${{ github.repository }}

  Perform weekly repository maintenance:

  1. Check for outdated dependencies in package.json
  2. Scan for security vulnerabilities using `npm audit`
  3. Review open issues older than 90 days
  4. Check for TODO comments in recent commits
  5. Verify README.md examples still work
```